**Can a thread blocked on a permission request be archived?**

Yes. In Claude Managed Agents (beta), a subagent thread that stopped with `requires_action`, for example while awaiting a tool permission, is treated as `idle`, and idle is the condition that archiving requires. No interrupt is needed first. With the Python SDK, the returned object's `status` and `archived_at` show the outcome:

```python
archived = client.beta.sessions.threads.archive(thread.id, session_id=session.id)
print(archived.status, archived.archived_at)
```

The method is `client.beta.sessions.threads.archive`, with `thread.id` passed positionally.